A deployment plan that pairs Claude Opus 5.6 with Microsoft Foundry's Hosted on Azure option cannot be carried out, because the model is not available that way. Foundry provides Claude Opus 5.6 under exactly one of its two hosting options. To keep the model and stay on Foundry, the plan has to change the hosting option to Hosted on Anthropic.